Text from an agent lands on a Claude Managed Agents (beta) stream in finished pieces, each released after its model request has completed. That timing suits a log that records completed replies. A live panel meant to display a reply while the model is still writing it needs something else. The finished pieces are buffered `agent.message` events, and the in-progress display is built with event delta previews.